Teachers who want help with subject knowledge, without risk to their professional standing, can get it privately from a tool that Rising Academies built. The same tool opens conversations about lesson planning on its own initiative, carries them over multiple messages, and follows up with a check-in if a user doesn't reply. Anthropic's customer case study puts the share of interactions going through Claude at 95%. The tool is called Tari.